An on-call engineer named Aisha notices that a single user request shows up as disconnected pieces in her tracing tool, and the logs of her Model Context Protocol (MCP) server no longer line up with the client's. A recent tidy-up had renamed a key in the `_meta` field to `io.modelcontextprotocol.traceparent`.

That rename is the exact case MCP proposal SEP-414 (created 2025-04-25, Final) warns about. Namespacing the OpenTelemetry trace key in this way will break traces and log correlation. The key has to stay plain `traceparent`, as an exception to the DNS prefixing convention for `_meta` keys:

```json
"_meta": {
  "traceparent": "00-0af7651916cd43dd8448eb211c80319c-00f067aa0ba902b7-01"
}
```

Aisha's fix is to revert the rename. SEP-414 is a historical record of the accepted design; the current MCP specification is authoritative.